# How the `cma-sandboxes` chart adapts to a cluster

The Helm chart `cma-sandboxes` runs Claude Managed Agents (CMA) self-hosted sandboxes on GKE, EKS and other Kubernetes clusters. Several of its settings describe the surroundings of a sandbox pod: its runtime, its storage, its DNS and the server it works with.

**Runtime.** A RuntimeClass selects the container runtime for a pod. `runtimeClass.name` names the one that sandbox pods use, and its default is `gvisor`. To see what a cluster offers, run `kubectl get runtimeclass`. With `platform: eks`, the chart creates the class itself for the `runsc` node group, and `runtimeClass.create: false` turns that off.

**Storage.** Every session gets a volume at `/workspace`. Its StorageClass comes from `sandbox.workspace.storageClassName`. If the setting is absent, the cluster's default class applies, which `kubectl get storageclass` shows with the mark `(default)`.

**GKE specifics.** `gke.dns`, together with `gke.kubeDnsUpstreamIP`, tells the chart how the cluster serves DNS, and the default is `kubeDns`. `gke.sandboxAPIVersion` selects the Agent Sandbox API version. It is `auto` unless you write `v1alpha1` or `v1beta1`.

**Server location.** `egress.cmaServer` has no default and must come from you. It locates the CMA server in exactly one of three ways:

| Form | Where the server is |
|---|---|
| `public: true` | `api.anthropic.com`, or a custom base URL on a public address |
| `pods` | In this cluster, identified by `namespace` and `matchLabels` |
| `cidr` | On a private address outside the cluster, such as `10.20.0.5/32` |

For `pods` and `cidr`, the server's port goes in `port`.